An IT administrator at a design agency has been asked to approve an AI assistant for the company chat. Before saying yes, she wants to know whose settings would govern it and whether the messages would still follow the rules the agency already set for keeping conversations. Anthropic answered both points when it launched Claude in Slack, its app for Slack workspaces, on October 1, 2025. Claude in Slack maintains the same security standards and privacy settings as the user's Claude account, and individual users authenticate with their existing Claude accounts. Slack conversations follow the organization's retention policies and security settings. As a workspace administrator, she also controls organization-wide approval of the app.